A tutorial bookmarked by a developer at a textile manufacturer begins with signing in at platform.claude.com and generating a secret. Her defect-log summarizer, though, will reach Claude through the cloud platform that her company already uses, and she wonders whether the tutorial's first step is hers to follow.

It isn't. Creating a Developer API key in the Claude Console, with the **Create key** button at `platform.claude.com/keys/api-keys`, is the procedure for the Claude API. Anyone using Claude through a cloud platform follows that platform's authentication steps instead. For the summarizer, she skips the Console key and sets up access the way her cloud platform prescribes. The Console steps would become relevant if she built something that calls the Claude API itself.